**Which Claude API savings can hurt answer quality, and which can't? I'd like a way to sort them.**

Sort them into two groups. Free wins lower what you pay while output quality stays the same: prompt caching, input-token hygiene, loop hygiene, output-token hygiene and batch processing. Tradeoff levers exchange intelligence for a lower cost: budgets, effort, model choice and multi-model architectures.

The grouping also sets the order of work. Apply the free wins first and reach for tradeoffs afterwards, because only the tradeoffs change what the model can do, and overshooting on them costs quality. One caution applies if response time matters: some levers add latency, batch processing above all, so track seconds alongside dollars.